A crossword publisher is setting up a side-by-side trial of older and newer Opus and Sonnet models. In each run, Claude must write a script that queries the word list tool repeatedly, so the trial should include only models able to do that.

The Claude API feature is programmatic tool calling, in which Claude's code calls a developer's tools inside a code execution container. It requires the code execution tool at `code_execution_20260120` or later. The eligible candidates are these.

Opus: `claude-opus-5-6`, `claude-opus-5-5`, `claude-opus-5`, `claude-opus-4-8`, `claude-opus-4-7`, `claude-opus-4-6` and `claude-opus-4-5-20251101`.

Sonnet: `claude-sonnet-5-6`, `claude-sonnet-5-5`, `claude-sonnet-5` and `claude-sonnet-4-6`.

For an automated check, the trial harness can read each model's `capabilities.code_execution.supported` value from the Models API before sending a request.